When a Rivet module client authenticates with Server-to-Server (S2S) OAuth, it needs an account ID, and that is the only case in which the Zoom plugin for Claude lists the value as required. The plugin's Rivet SDK reference points to the Zoom App Marketplace, under the Server-to-Server OAuth app's App Credentials, as the place to get it. The value goes into the `.env` file under the key `RIVET_ACCOUNT_ID`:

```env
RIVET_ACCOUNT_ID="..."
```